**If the Claude API's tool search tool chokes on a broken regex mid-request, what status code should I expect?**

Expect 200. The 400 status covers problems that stop the API from processing the request at all, such as deferring every tool. A search that fails during execution comes back in a normal 200 response, with the error inside the body:

```json
{
  "type": "tool_search_tool_result",
  "tool_use_id": "srvtoolu_01ABC123",
  "content": {
    "type": "tool_search_tool_result_error",
    "error_code": "invalid_tool_input",
    "error_message": "Invalid regular expression pattern: missing ) at position 1"
  }
}
```

To detect these failures, look through the response's content blocks for `tool_search_tool_result` and check whether its `content` has the type `tool_search_tool_result_error`. The `error_code` field gives the category, and `error_message` describes the specific problem.